**Worked example: matching a housing question to the Fragua Data USA plugin**

Suppose a user wants to know the price per square foot of homes in a U.S. market, and also wants to see comparables. The steps below check whether Fragua Data USA, a plugin in the Claude marketplace, fits that request.

**Step 1: Check the country and subject.** The question concerns housing in the United States. Fragua Data USA supplies U.S. real estate market data, so the request falls within its subject.

**Step 2: Compare the topics with the skill's description.** The plugin contains a skill called fragua-data-usa, whose job is to answer questions about U.S. real estate markets and demographics. According to its description, the skill should be used when a user asks about topics such as home prices, price per square foot, supply, listings or comparables. Both things that this user wants, price per square foot and comparables, are named there. A follow-up question about supply or listings in the same market would match the description as well.

**Step 3: Identify what the skill relies on.** To answer, fragua-data-usa uses the plugin's other included component, a connector listed under the name Fragua Data Usa. That connector connects to apiv2.atlas-reanalytics.com.

**Step 4: Name the data provider.** If the user asks where the market data originates, the plugin's marketplace listing credits Fragua by Atlas Real Estate Analytics.

**Result:** The request matches the plugin on country, subject and topic, with the fragua-data-usa skill answering through the Fragua Data USA connector.